**Pass marks versus descriptive numbers in binder-gauntlet**

The binder-gauntlet skill (Anthropic's anthropics/life-sciences repository) produces many numbers for each designed protein binder, but they do not carry equal weight.

| Measure | Check | How it is used |
|---|---|---|
| DockQ (agreement with the designed pose) | A1 | ≥ 0.49 is "medium", ≥ 0.23 is "acceptable" |
| Binder Cα RMSD to the design | A1 | ≲ 2 Å |
| Interface pAE | A1 | < 10, calibrated for AF2 initial-guess |
| pLDDT of the binder folded alone | A2 | > 80 |
| RMSD to the designed monomer | A2 | ≲ 1–2 Å; BindCraft's filter is ≤ 3.5 Å bound-vs-unbound |

For predictors other than AF2 initial-guess, interface pAE is shown next to the controls' values instead of being tested against 10.

Other results are flags or descriptions. A2 flags fold-on-binding designs. A8 co-folds two copies of a binder and flags a confident homodimer, particularly when the binding face is buried; SEC-MALS has shown some designed binders to be dimeric.

A10 reports interface-contact persistence and pose RMSD spread across seeds, predictors and, optionally, short molecular dynamics (MD). MD is a red-flag screen only, since the skill's authors know of no published evidence that it lifts hit rates beyond A1-type filters. A11 covers buried solvent-accessible surface area (SASA), shape complementarity, interface H-bonds and salt bridges, buried unsatisfied polar atoms and interface hydrophobic fraction, labelled uncalibrated without Rosetta or FoldX.

B6 gathers stability proxies: monomer pLDDT, design-vs-refold RMSD, inverse-folding or language-model log-likelihood, and helix capping and buried-polar sanity. De novo miniproteins are typically hyperstable (Tm > 70–90 °C), so these serve as a sanity check and not a ranking. B7, designability, reports an inverse-folding model's sequence recovery of the backbone and how many alternative sequences refold to it.